**We manage human accounts well, but keys and AI agents around Claude are a blind spot. Which Compliance API integrations deal with those?**

Look at Token Security and Venice, which both connect through the Claude Compliance API.

Token Security discovers, governs, and secures the non-human identities (NHI) that power Claude usage. It surfaces stale keys, ownership gaps, and agent activity within a unified NHI security platform.

Venice links agents to people. It discovers Claude Enterprise users and correlates AI agents with their owners' identities, scores each one's blast radius, and flags standing privilege so that security teams can move it to just-in-time access.

Token Security fits a hunt for stale keys and missing owners, while Venice fits an effort to reduce standing privilege in Claude Enterprise.